**The `broker` flow on a gateway or Amazon Bedrock proxy**

A `broker` sign-in flow on an organization's gateway or Amazon Bedrock proxy changes how an administrator enables Claude Code sign-in in the Enterprise Admin Console. Simply turning on **Allow sign-in from Claude Code in terminals and IDEs** isn't the procedure in this case. The administrator takes the last step of "Allow browser sign-in where your gateway uses the Entra broker" instead. That step turns on both switches, and it can be done for a group or for everyone.